**Q: We run Claude through Google Cloud, the Anthropic-managed offering. Can the API retry refusals on another model there, or is that only for direct Claude API users?**

It works on both. The feature is called server-side fallback: the API retries a refused request on another model and returns one response to your application. It is available on the Claude API and on Claude Models on Google Cloud (Anthropic managed), and its status is beta on each.

The beta header is `server-side-fallback-2026-07-01`. Using the feature adds no charge of its own, and each attempt is billed at the prices of the model that ran it, with the per-attempt record in `usage.iterations`.